One JSON body is enough to tell a Claude Managed Agents vault which MCP server agents should call under their own identity:

```json
{
  "display_name": "Tickets",
  "auth": {
    "type": "wag",
    "mcp_server_url": "https://mcp.example.com/mcp",
    "scope": "tickets:read"
  }
}
```

Send it with `anthropic-version: 2026-10-21` and `anthropic-beta: managed-agents-2026-04-01`. For `Authorization: Bearer`, use the output of `ant auth print-credentials --access-token` (a CLI sign-in token) or another supported credential, which excludes Admin API keys. The result is a `wag` credential for workload authorization grants, in beta on the Claude API and available by request. The endpoint is `POST https://api.anthropic.com/v1/vaults/{vault_id}/credentials`.